Limiting tool count is a recommended practice for tool use with the Claude API: the set of tools offered to Claude in a request should stay focused. The reason is that too many tools can confuse the model. A tool here is a function defined with a name, a description and a JSON Schema for its inputs. As an example, an assistant built only to answer weather questions can be given `get_weather` and leave out unrelated tools such as `send_email`.